**Q: We want Claude to read from our research platforms and document stores. In the anthropics/financial-services repo, does each vertical plugin configure its own data hookups?**

No, they are configured in one place. The anthropics/financial-services repository calls these hookups connectors. A connector is an MCP (Model Context Protocol) server that wires Claude to a firm's data, such as terminals, research platforms and document stores. All connectors are centralized in the core financial-analysis plugin and shared across the other plugins. The file that holds them is:

```
plugins/vertical-plugins/financial-analysis/.mcp.json
```

One condition applies before a connector is usable: MCP access may require a subscription or API key from the provider. Having a provider listed in Claude for Financial Services is therefore separate from having access to that provider's data.